Keeping one legal matter's files apart from another's is handled through matter workspaces in Anthropic's claude-for-legal regulatory-legal plugin. Reading across matters is forbidden unless `Cross-matter context` is `on`. In-house users have workspaces off by default and work from practice-level context. Where the `## Matter workspaces` setting in the practice-level CLAUDE.md is enabled and no matter is active, the user is asked which matter applies and can answer with `/regulatory-legal:matter-workspace switch <slug>` or `practice-level`. The active matter's `matter.md` supplies overrides, and outputs go to `~/.claude/plugins/config/claude-for-legal/regulatory-legal/matters/<matter-slug>/`. The gap-surfacer skill follows these rules.